**We're about to try the 5.6 Opus and Sonnet models from our Ruby app. When did the SDK add them, and did anything else come along in that release?**

Anthropic Ruby SDK 2.24.0, released on 2026-12-21, added both models. Their identifiers are `claude-opus-5-6` and `claude-sonnet-5-6`.

That release brought three other additions worth knowing about:

- The `schema_enforcement_failed` stop reason.
- Thinking titles, which were added as a beta feature.
- Support for Academy enrollments.

If your code branches on the stop reason of a response, `schema_enforcement_failed` is a new value to account for once you move to 2.24.0.